Without a valid token, a client can't receive the requests meant for your Claude Enterprise MCP tunnel. A thief who obtains that token and nothing more gains the ability to redirect requests to their own tunnel client, which can make the requests fail, yet the contents stay unreadable to them. The credential in question is the connect token, which authenticates the outbound TLS connection that your tunnel client opens.